**Q: I only need some dummy conversations on disk to test a history UI. What's a low-token way to configure the Python Agent SDK for that?**

Turn off tools and cap each run at one turn. The Claude Cookbook session browser tutorial, published March 30, 2026, created its demo sessions with these Claude Agent SDK options:

```python
from claude_agent_sdk import ClaudeAgentOptions

opts = ClaudeAgentOptions(
    model=MODEL,
    cwd=DEMO_DIR,
    max_turns=1,
    allowed_tools=[],
    setting_sources=[],
    permission_mode="default",
)
```

`MODEL` holds the model ID (`"claude-haiku-5-5"` in the tutorial) and `DEMO_DIR` the project directory. `allowed_tools=[]` makes the run text-only with no tool loop, and `max_turns=1` limits it to a single turn. Those two settings keep token usage minimal.